**`databricks-ai-functions`**

The `databricks-ai-functions` skill, part of the Databricks plugin for Claude, is about using the AI Functions that are built into Databricks. Its description in the Claude plugin marketplace names these functions, among others:

```
ai_classify
ai_extract
ai_summarize
ai_mask
ai_translate
ai_fix_grammar
ai_gen
ai_analyze_sentiment
ai_similarity
ai_parse_document
ai_prep_search
```

The list above is not exhaustive, since the skill's description goes on to name more after `ai_prep_search`.